**Four fields and eight headings for documenting a slash command**

Four metadata fields and eight headings make up the embedded documentation of a self-documenting Claude Code slash command. The fields identify the command: COMMAND, VERSION, AUTHOR and LAST UPDATED. After them, the headings run PURPOSE, USAGE, ARGUMENTS and EXAMPLES, then REQUIREMENTS, RELATED COMMANDS, TROUBLESHOOTING and CHANGELOG. All twelve sit inside one HTML comment (`<!-- ... -->`), as laid out in the complete command template of `documentation-patterns.md`, part of the command-development skill in the plugin-dev plugin.